**Checking identity, quota and formats in Google Drive**

Three questions have one answer in the Google Drive API v3: who the current user is, what the storage quota is, and which formats can be imported or exported. A caller names the matching response fields in the `fields` parameter:

```
fields=user,storageQuota,exportFormats,importFormats
```

The endpoint that takes this selection, as documented by the google-drive-api skill in the claude-tag-plugins google-drive plugin, is `GET /about`.